A developer is building a helpdesk assistant for a bicycle shop. Mechanics testing it have two requests. They want a stop button for the moments when Claude starts answering the wrong question, and they want to add a photo of a worn chain to what they type.

Both requests point to one capability of the Claude Agent SDK: sending messages to a running agent. It lets an application interrupt Claude's response or attach an image to a message. This is separate from streaming output, which is enabled with `include_partial_messages` (Python) or `includePartialMessages` (TypeScript) and carries events from Claude to the application.

If the assistant renders replies from stream events, an interrupted turn still delivers the message's `message_stop` before the turn ends. Before Claude Code v2.1.290 it could be missing. The TypeScript SDK bundles that version or later from v0.3.290, and the Python SDK from v0.2.164.